**Q: Fastest sanity check that my eval's test suite would actually reject bad code from Claude?**

Try to fool it by hand. Write an answer that is deliberately wrong but plausible, the sort of thing that looks like a real solution, and run it through the tests that act as your grader. For a sorting task, that could be a function that sorts correctly but drops duplicates. Confirm that it fails. If it passes, the grader is too lenient: the tests are not thorough enough to catch wrong answers, and they need strengthening before the scores mean much. Plausibility matters, because the aim is to probe the near misses that thin tests let through.